The `error` event of a Claude Messages API stream, the server-sent event that reports failures such as `overloaded_error`, is not delivered to application code that streams through an Anthropic SDK. The SDK reacts to it by ending the stream. The code that was reading the stream then gets an error in place of the event, so that reading code is where an SDK user handles the failure.